**We force tool use with `tool_choice` set to `any`. Since the wait tool is built in, I assume it's excluded from the choices?**

It isn't excluded. The wait tool (`wait_20261101`, which lets Claude wait for the result of an async tool call on the Claude API) counts as one of the request's tools like any other. Where forced tool use is allowed, a `tool_choice` of `any` can land on `wait`, and a `tool_choice` of `tool` can name it explicitly.

Plan for it outside forced tool use as well. Once the entry is in `tools`, on a model that supports async tools, Claude can call `wait` in any response, including one where nothing is running. Your tool loop has to answer each wait call.